A developer who wants to list, inspect, download, delete or mark the read status of Zoom Phone voicemails has seven operations to choose from. Listing works at the level of one user or of the whole account, and details can be reached through a call log or through the voicemail's ID. All seven are called against `https://api.zoom.us/v2`. They are grouped under the tag named Voicemails in `phone.md`, the Zoom Phone API reference that the Zoom plugin's rest-api skill carries in the anthropics/knowledge-work-plugins GitHub repository.